AI Fluency Framework & Foundations is a Claude Academy course that goes deep on the human competencies of AI use. Its counterpart, the AI Capabilities and Limitations course, provides the machine-side context for those same competencies. For anyone who finishes AI Capabilities and Limitations without having taken AI Fluency Framework & Foundations, Claude Academy names the latter as the natural next step.